`CLAUDE_AX_ANNOUNCEMENT_HOLD_MS` is an environment variable for Claude Code's screen reader mode, the plain linear-text interface. It sets how many milliseconds the screen stops updating after the user approves a plan, so that the screen reader can announce the new permission mode. Claude Code v2.1.288 or later is required.